**Handling read-only files in a text editor tool handler**

*Some files in my working directory aren't writable by the process that runs Claude's edits. How should the handler surface that?*

Send it to Claude as a failed tool result. The text editor tool (`str_replace_based_edit_tool`) on the Claude API runs in your environment, so your code is what hits the permission problem. Whether it occurs while creating, reading or modifying a file, return a `tool_result` in a `user` message with an appropriate error string and `"is_error": true`. For a blocked write:

```json
{
  "role": "user",
  "content": [
    {
      "type": "tool_result",
      "tool_use_id": "toolu_01A09q90qw90lq917835lq9",
      "content": "Error: Permission denied. Cannot write to file.",
      "is_error": true
    }
  ]
}
```

The `tool_use_id` must be the `id` of the `tool_use` block whose command was denied.